# Questions and Answers on Running MCP Servers Locally

These answers cover Model Context Protocol (MCP) servers that run on a laptop or workstation you control.

**I can't use containers. What else isolates a server?**
You can use a lightweight virtual machine dedicated to development work, or your operating system's process-sandboxing facilities. Some MCP-focused runtimes and client integrations also wrap servers in containers for you. Following the pattern of isolation matters more than the choice of tool.

**I keep no secrets in environment variables. Are my credentials safe?**
Files count too. `~/.ssh`, `~/.aws` and directories like them are credentials on disk, and it takes process isolation to put them out of a server's reach.

**Can I paste a long-lived API key into my client's config file?**
Avoid it. That file is plaintext in a known, predictable location. If your client can reference the operating system's secret store, use that: macOS Keychain, Windows Credential Manager, or the freedesktop Secret Service on Linux.

**A server with a small job asks for a very broad root directory. Should I agree?**
That request is overreach. Offer a narrower directory, or pick another server.

**My bridge to a remote server binds to 127.0.0.1. Is that enough protection?**
No, because the loopback address is not an authentication boundary. Any local MCP component that listens on a port, including bridges, development tools and locally hosted HTTP servers, is reachable by other processes on the machine and by websites through your browser. It needs real authentication and origin validation, and it needs to be updated promptly when an advisory lands.